If a tool added or removed mid-conversation seems to be forgotten after the history was compacted into a summary, the Anthropic Go SDK tool runner may have hit a rare case. The model has reverted to the set in `Params.Tools`, and nothing in the runner notices. To restore the change, call `AddTools` or `RemoveTools` once more following that compaction (these use the `inline-tools-2026-09-15` beta). The cause is a compaction response that came back without `tool_changes` although the summarized messages did alter the tools.

```go
runner.RemoveTools(dbQueryTool) // re-apply a lost removal
```